**Worked example: three documents in one day with the Engineering plugin for Claude**

Suppose a software team had a database outage yesterday and is also weighing a redesign of its application. Its lead has added Engineering, a plugin from the Claude plugin marketplace. According to the marketplace listing, the plugin works with a user's existing tools or standalone. The three requests below are example prompts quoted from that listing.

**Morning: the standup.** A standup is a short meeting at which a team reports progress. To prepare, the lead uses the standup summary prompt:

> "Summarize our team's recent commits and PRs into a standup update"

Commits are saved code changes, and PRs are pull requests, meaning changes proposed for review.

**Midday: the outage.** The team wants a post-mortem, a report written after an incident. The listing files this use under incident response, with this prompt:

> "Write a post-mortem for yesterday's database outage with root cause analysis"

The closing phrase asks for the report to address the underlying reason for the failure.

**Afternoon: the redesign.** The application is a monolith, built as a single unit, and the team is considering splitting it into microservices, which are smaller separate services. An ADR, or architecture decision record, is the document that sets down a choice of this kind. The lead turns to the listing's architecture decision prompt:

> "Draft an ADR for migrating our monolith to microservices"

Over the day the lead has asked the Engineering plugin for a standup update, a post-mortem, and a draft ADR.